**A full method list leaves a gap in a Claude Tag block entry**

This list looks complete, yet a block entry that uses it still doesn't stop `PROPFIND` or any other method outside it:

```json
{"methods": ["GET", "HEAD", "POST", "PUT", "PATCH", "DELETE", "OPTIONS"]}
```

Those seven are all the names the field accepts, and blocking extends only to what is listed. Closing the gap means replacing the list with `null`. The field is `methods`, inside the `match` object of a Bundle's domain entry in the beta Claude Tag API for Claude Enterprise organizations.